**Making Claude remember something an import missed (legacy memory)**

When a detail didn't carry over from a memory import, perhaps because Claude's memory focuses on work topics, the user can enter it directly. In the older Settings layout, that means clicking "View and manage memory" under Settings > Capabilities; in the updated layout, choosing "Open" or "Manage" beside Claude's memory in Settings > Your Claude. On the legacy memory experience, Claude's earlier memory version, information added this way is called an edit.